Sofia reaches her build server with a long terminal command that hops through another machine using `-J`. She wants Claude Desktop to run Claude Code on that server, and plans to paste the whole command in.

The **SSH host** field in Desktop's **Add SSH connection** dialog takes three forms: a name from `~/.ssh/config`, a `user@hostname` address, or an `ssh` command that sets only a port, a user, or a key file. Examples of each:

```
devbox
dev@build.example.com
ssh -p 2222 -i ~/.ssh/id_ed25519 dev@build.example.com
```

Her `-J` option isn't one of those three settings. Any other `ssh` option belongs in a `Host` entry in `~/.ssh/config`, so Sofia moves the hop into such an entry and types that entry's name, such as `devbox`, in the field.